Some requests can stay outside the record of Anthropic personnel's data access for as long as they're kept. For a company offering Enterprise Frontier Safeguards (EFS) on Claude Platform, Claude Platform on AWS, or Claude Models on Google Cloud (Anthropic managed), this affects requests sent soon after the record is enabled in a workspace already carrying traffic. The remedy is a new workspace for that traffic. It avoids the lasting gap in Access Transparency, the Compliance API feature involved, but not the wait of up to 2 hours before recording starts.